**Q: If I tell Claude the first email in an outreach sequence looks good, I assume that doesn't queue the rest. Is that how outreach-composer works?**

That's correct. In the outreach-composer skill of Anthropic's Small Business plugin, approval is per batch and per stage. The skill's gotchas file states, "Approving message one is not approving messages two through four." Claude is told to state what will happen, covering how many messages, to whom, over what period and from which address, and then wait for a yes:

```
4 messages to Dana Whitfield over 21 days, from ray@okonkwomechanical.com.
Queue it?
```

The file's reason is that email goes out under the owner's name to real customers and prospects with no undo, and a wrong send can cost a relationship the owner spent years building.